**Three ways a deposit can fail to reconcile**

When payment processor deposits are compared with QuickBooks bank deposits, a failed match takes one of three forms in the month-end-prep skill of Anthropic's Small Business plugin. If the amounts differ by less than USD 0.50 but the dates disagree, the cause is usually timing and the priority is low; the flag is `DATE_MISMATCH`. A processor deposit that matches nothing at all is flagged `MISSING_IN_QB`. A QuickBooks deposit with no processor record behind it, which may be ACH, a check or other income, is flagged `UNMATCHED_DEPOSIT`.